`/law-student:cold-call-prep`, from the Law Student plugin in Anthropic's anthropics/claude-for-legal repository, begins by loading a configuration file about the student:

```
~/.claude/plugins/config/claude-for-legal/law-student/CLAUDE.md
```

From that file it takes the class list, the professors and the student's learning style. It then combines this stored context with whatever the user provides for the session: a case name, case text, casebook pages or a reading list.